A freelance developer looks after the website of an architecture studio, and the site is built on Webflow. He already uses Claude for other work and wonders whether it can act inside the studio's site itself, so that he isn't copying suggestions out of a chat window and pasting them in by hand.

It can, through Webflow's MCP server. An MCP server is the connection point through which Claude reaches an outside product, and Webflow's lets Claude work directly in a user's Webflow site. According to Webflow's Claude Marketplace listing, because Claude works with Webflow's MCP, users can build, manage, and optimize sites "with context, control, and governance." For the developer, that covers building new parts of the studio's site as well as managing and optimizing what is already there.